Three fast questions come before deep debugging in the partner-built Zoom plugin for Claude. Does the routing matrix still lead to `SKILL.md` files that exist? Do the use-cases include at least one concrete implementation chain? Is the guidance on OAuth and scopes in line with the current Zoom Marketplace app model? The General Skill 5-Minute Preflight Runbook, in the anthropics/knowledge-work-plugins repository, groups these as its quick probes.